**Q: I do sales prospecting. What can Clay do for me from inside a Claude chat?**

Anthropic listed four things for the Clay interactive connector when it announced the feature on January 26, 2026. You can research companies. You can find contacts with email and phone info. You can pull data such as company size and funding. Then you can draft personalized outreach directly in your conversation. Clay appears in Claude as an interactive connector, a tool that shows up inside the chat through MCP Apps, an extension to the Model Context Protocol, so the research and the drafting take place in the same conversation.